An architect drafting the design for a city bike-rental support tool has reached the box labeled "how we prove who we are to Claude." She has written down a single approach and wonders whether alternatives exist, since the tool will be touched both by people at keyboards and by unattended jobs.

Claude Platform has three credential options for authentication:

1. API keys
2. Interactive OAuth login
3. Workload Identity Federation, abbreviated WIF

Her design can therefore list all three and pick among them. The authentication overview on platform.claude.com explains when to use each option. A separate WIF reference covers the credential precedence order, the schema of the profile configuration file and the layout of the configuration directory, which are worth reading once she knows which credentials the tool will use.